Intro animations, hover effects and a first-time setup screen are additions a person can request from Claude after it builds an interactive app. They supply the motion and small personal touches that separate a prototype from something the person wants to use. A setup screen might ask for a name and birthday, put the name in the header and show the calculated age somewhere subtle. A completed card might explode into hundreds of tiny, dissolving particles that keep its colors.